**A 400 error on the effort message during a credit retry**

If a retry that carries a fallback credit token returns a 400 error for its effort message, send it again with neither the message nor the token. Claude Sonnet 5 calls for that form from the start. Claude Opus 4.8 differs: a token-bearing retry keeps the message in at first. Without any token, omit the message on both models. These rules exist because the two models lack per-message effort.